**`_dump_str` and embedded control characters**

`_dump_str` in Python toml 0.10.2 drops the escape backslash on an embedded control character:

```
_dump_str('a\x01b')  →  "ax01b"
```

The run1-toml difference report in Anthropic's `code-migration-kit-with-claude-code` repository found that Translation A, the rulebook-guided TypeScript port, reproduced this corruption through an invented `_repr`, since the rulebook had no mapping for `%r`. Translation B, the scratch port, emitted valid TOML from `escapeString`. The verdict was "rulebook right" on posture: the acceptance gate is behavioral comparison against the original, so B's fix would make every control-character scenario differ, indistinguishably from translation errors. The report said the fix should ship as a flagged post-parity patch (Amendment 1).